**Q: I figured the two Zoom Phone voicemail read scopes list exactly the same APIs, and only the audience changes. True?**

No, the admin version has one more. In the Zoom plugin's `classic-scopes.md` reference (Anthropic's `knowledge-work-plugins` repository), the classic OAuth scope `phone_voicemail:read`, which views your own call voicemail information, has four associated APIs: Get voicemail details, Get user voicemail details from a call log, Get user's voicemails, and Download a phone voicemail. `phone_voicemail:read:admin` views all users' call voicemail information and lists those same four along with a fifth, Get account voicemails, which `phone_voicemail:read` lacks.